A support ticket reaches Owen, who maintains an internal MCP (Model Context Protocol) client: a reporting tool has vanished from the tool list, and nothing explains why. After an afternoon of digging he finds that his own client dropped it silently.

The drop was correct. The tool put `x-mcp-header`, the annotation that mirrors a parameter into an HTTP header, on a parameter of type `number`. SEP-2243 (created 2026-02-04, status Final) does not permit that, and a client on the Streamable HTTP transport MUST exclude such a tool from the `tools/list` result.

The silence is what Owen should change. SEP-2243 says clients SHOULD log a warning when rejecting a tool definition, and that the warning includes the tool name and the reason for rejection. He adds a log entry naming the tool and the violated constraint. As a Final proposal it records the accepted design; the current MCP specification carries later changes.